**Our in-house Compose template puts a `ports:` mapping on every service. Should the tunnel file follow the template?**

No, this stack has to break the convention. The Compose file for a Claude Enterprise MCP tunnel must stay free of `ports` entries. The stack's proxy, `mcp-proxy`, doesn't authenticate whoever calls it, so a process that can reach the proxy can also reach your MCP servers.

Leaving out `ports` is one of three measures that keep other processes away from the proxy. The second concerns the Docker network that Compose creates for the stack: keep other containers off it. The third concerns the Linux host itself: limit who can run processes there. Apply all three, since each closes a different way of reaching `mcp-proxy`.